A GoHighLevel user who wants to see which leads have not yet been answered, and to have a message drafted for each one, can turn to a MakeBox plugin in the Claude marketplace. It writes a ready SMS or email per waiting lead and holds back anything the user has not approved. That plugin is called Lead Follow-Up for GoHighLevel.